**`Svg` in a Claude Code mod**

`Svg` is the element with which a Claude Code mod draws an SVG document in the Desktop app and the VS Code extension. Its `source` prop holds the SVG markup:

```javascript
Svg({
  alt: 'Three bars of rising height',
  width: 120,
  height: 60,
  source:
    '<svg xmlns="http://www.w3.org/2000/svg" viewBox="0 0 120 60"><rect x="10" y="40" width="20" height="20" fill="#2e7d32"/><rect x="50" y="25" width="20" height="35" fill="#f9a825"/><rect x="90" y="5" width="20" height="55" fill="#c62828"/></svg>',
})
```

The terminal behaves differently: a pane that returns only an `Svg` opens empty there. A terminal pane is a sidebar beside the transcript or a framed region above the prompt.